A warehouse inventory bot reads response headers from its Claude calls. After the team switched to `AsyncAnthropic`, the line `message = response.parse()` no longer gave them a usable message.

The cause is the return type. In the Anthropic Python SDK, methods called through `.with_raw_response`, the property that exposes the raw HTTP response, return an `APIResponse` on the synchronous client. Its `.http_response` attribute holds the underlying `httpx2.Response`. The async client returns an `AsyncAPIResponse`, and four of its methods must be awaited: `.parse()`, `.read()`, `.text()`, and `.json()`.

```python
import asyncio
from anthropic import AsyncAnthropic

client = AsyncAnthropic()


async def main() -> None:
    response = await client.messages.with_raw_response.create(
        max_tokens=1024,
        messages=[{"role": "user", "content": "Summarize today's stock count"}],
        model="claude-opus-5-6",
    )
    print(response.headers.get("request-id"))
    message = await response.parse()
    print(message.content)


asyncio.run(main())
```

Adding `await` before `response.parse()` fixes the bot.